The **Desktop usage** page in the Enterprise Admin Console reports approximate counts, not exact ones. It shows sessions and tokens for Claude Desktop third-party (Desktop 3P) deployments based on what each user's app sends. As one example of how counts can fall short, a Claude Desktop app that stops unexpectedly can lose its last few minutes of counts.